Event attribution, session acquisition and first-touch acquisition in Google Analytics 4 (GA4) differ from each other and from Ads reporting. Someone who needs those differences explained so as to reconcile credit, without treating the conversions of different platforms as equal, has a dedicated skill available in the Claude marketplace. It ships in the plugin Google Analytics Skills – Automations.app under the name `ga4-attribution-comparison`.